**When does an MCP extension feature work without being advertised?**

A feature that began as a Model Context Protocol (MCP) extension stops depending on advertisement once it is part of the core specification. The deciding factor is the protocol revision that a request declares. If the feature entered core in revision R, a request declaring R or anything newer gets it as ordinary core behavior, even when the extension's identifier is absent from the advertised capabilities. The process that brings this about is called promotion to Core, and a Standards Track SEP (the proposal type used for this purpose) carries it out.